**Pacing a bulk import of product photos**

An online furniture store wants to load its catalog of product photos into Anthropic's storage so that Claude can write descriptions from them. The developer's script launches uploads in parallel as fast as the network allows, and a second job lists files to track progress.

The Files API, which stores each upload under a reusable `file_id`, has a rate limit: file-related API calls are limited to approximately 500 requests per minute. The operations are free, but that ceiling still applies to them.

She adds a shared throttle so that the uploader and the progress job together stay below roughly 500 requests per minute. If the store needs a faster import, she can request a higher limit by contacting Anthropic sales at sales@anthropic.com.